**Q: I've always used min-max scaling, and I figure it's fine for my three candidate designs. Any reason the trade-study-report skill would object?**

There is. The trade-study-report skill in the Claude for Manufacturing plugin says not to use min-max with fewer than about four options, and three falls under that line. The skill's objection is that min-max turns any difference, however small, into 0 against 1, so a nearly tied criterion looks like a total win and a total loss. That can flip the ranking on the same data. For a measured criterion the skill defaults to ratio normalization instead, scoring `best ÷ value` where lower is better and `value ÷ best` where higher is better, so that proportions survive.